**Choosing effort level and fast mode before dispatching sessions**

To control the effort level or fast mode of the next background sessions you launch from Claude Code's agent view, set them in the same input where you describe tasks. Since Claude Code v2.1.299, that input has accepted `/effort` for effort level and `/fast` for fast mode, applying them to subsequently dispatched sessions. If you would rather choose from a list, leave the value off: v2.1.299 also brought up a picker for a valueless `/fast`, `/effort`, or `/model`. Agent view is a research-preview feature.